**Architecture decision record: retry refusals inline on Google Cloud**

**Context.** Our ticket-drafting service runs `claude-sonnet-5-6` through Claude Models on Google Cloud (Google managed) with a long cached prompt. After a refusal we retry on another model. We want fallback credit, which is in beta on this platform: it adds no fee, and it bills the tokens that the refused request read from cache at the fallback model's cache read price, which depends on the model, in place of its write price. The discount travels in a token attached to the refusal.

**Options.** (A) Put refusals on the nightly batch queue. (B) Retry in the process that received the refusal.

**Decision.** Option B, for two reasons.

The first is time. The token expires after 5 minutes, and a later retry pays the write price, so a nightly queue would never earn the credit.

The second is identity. This platform has no workspaces, and the token is bound to the caller identity. Amazon Bedrock, including bedrock-runtime, works the same way. Retrying in the same process keeps the call under the identity that holds the token.

**Spend controls adopted.** We apply all four that Anthropic recommends:

1. Every request that could be refused goes out with the beta, `fallback-credit-2026-07-01`.
2. The retry is sent inside the 5-minute window.
3. Where a partial response can be continued, we continue it.
4. Best-effort retries are monitored, since a failed token lets them through at the normal price.

**Portability.** The beta also covers the Claude API, Claude Platform on AWS, Claude Models on Google Cloud (Anthropic managed) and Microsoft Foundry, so the inline design carries over if we add a provider.